**The `transcripts` array in the Zoom RTMS summarization example**

`transcripts` is the array in which the meeting summarization example of the Zoom plugin's RTMS skill stores transcript segments. The `onTranscriptData` callback of the `@zoom/rtms` client decodes each buffer as UTF-8 and records the speaker from `metadata.userName` and the time as `new Date(timestamp)`. The entries are later joined into `speaker: text` lines.

```javascript
client.onTranscriptData((buffer, timestamp, metadata) => {
  const text = buffer.toString('utf8');
  transcripts.push({
    speaker: metadata.userName,
    text: text,
    time: new Date(timestamp)
  });
});

const fullTranscript = transcripts
  .map(t => `${t.speaker}: ${t.text}`)
  .join('\n');
```